**Why would the Claude Managed Agents tool runner in Go share a cancellable context with my event-following goroutine? Couldn't I pass it plain `ctx`?**

The shared context is what makes the session tool runner, which executes your allowed custom tool calls, end when your event loop ends:

```go
runCtx, stop := context.WithCancel(ctx)
go func() {
    defer stop()
    followSession(runCtx)
}()

runner := client.Beta.Sessions.Events.NewToolRunner(runCtx, session.ID, anthropic.SessionToolRunnerOptions{
    Tools: []anthropic.BetaTool{runTests},
})
defer runner.Close()
```

`followSession` is a function you write: it sends the `user.message` and follows the event stream. When it returns, `defer stop()` cancels `runCtx`, and the runner stops with it.

That link puts a duty on your function. An early return, such as giving up when the stream drops mid-turn, stops the runner as well. `followSession` therefore has to keep reconnecting until the turn is over.